**Briefing: The References Section of the Clinical Trial Protocol Skill**

*Scope.* In Anthropic's life-sciences repository, Step 4 of the clinical trial protocol skill instructs Claude to write Section 11, References. The target is 30-60 references over 60-150 lines, grouped by category and built from the research data collected in Step 1.

*Categories and counts.* Six categories are defined:

- FDA guidance documents: 5-10
- Similar clinical trials: 10-20
- Device-specific references: 5-10, included only if the intervention is a device
- Background literature: 10-20
- Intervention documentation: 2-5
- Regulatory references: 5-10

*Citation rules.* Each similar trial carries its ClinicalTrials.gov identifier, following this template:

```
[Authors]. [Title]. [Journal]. [Year];[Vol]:[Pages]. ClinicalTrials.gov Identifier: NCT[number].
```

Background literature, meaning key publications on the disease, the intervention's mechanism and prior studies, is cited in AMA or Vancouver style. Intervention documentation covers the manufacturer's Investigator's Brochure or Instructions for Use (IFU) and technical specifications, and such entries are marked TBD if needed.

*Device trials.* When the protocol concerns a device, four kinds of FDA record are listed. The first is the 510(k) Summary of the predicate device, identified by a K number. The second is the De Novo Classification Order, identified by a DEN number. The third is the device's FDA classification with its product code, and the fourth is Class II Special Controls Guidance for that type of device. A protocol whose intervention is a drug omits this category and uses the other five.